On a coding-practice site, each learner's exercise is checked by a Claude agent, and leftover files from one session keep turning up in the next because everything shares a directory. The developer wants a clean container every time.

With a self-hosted Managed Agents (beta) environment, the `ant` CLI poller accepts `--on-work <script>`, which runs your script once per work item. That script can spin up a fresh container for the session. On the host (the script name here is an example):

```sh
ant beta:worker poll --environment-id env_... --on-work ./start-container.sh
```

Inside the container, the entrypoint is a different subcommand:

```sh
ant beta:worker run --workdir /workspace
```

One case changes the entrypoint. If the session needs memory stores, run the SDK worker (`EnvironmentWorker.handle_item()`) in the container instead, because the CLI worker does not mount them.